Marcus leads a small infrastructure team and is trimming the outside tools attached to his Claude Code sessions. He rarely asks for shared write-ups, so he plans to remove the document-writing entry from his `/mcp` list. He does, however, ask Claude every week to "make a shared task spreadsheet" for the on-call rotation.

The entry is `claude.ai Claude Docs`, the claude.ai connector through which Claude Docs reaches Claude Code. It can be turned off by itself, without disabling his other claude.ai connectors. Marcus should leave it on anyway. His spreadsheet requests use the Sheets artifact template, and Claude writes the content of both the Docs and Sheets templates through this same connector. Someone who uses neither template can switch it off. Someone who already turned it off and wants Sheets has to turn it back on first.